Receiving a remote participant's video or screen share in the Zoom Video SDK for Linux begins with the user object. A callback such as `onUserJoin` supplies the `IZoomVideoSDKUser*`. For video, call `user->GetVideoPipe()`; for the screen share, call `user->GetSharePipe()`. Then pass a resolution, here `ZoomVideoSDKResolution_720P`, and your callback delegate to `subscribe`. Both getters return an `IZoomVideoSDKRawDataPipe*`, which the Zoom plugin's guide calls a pipe.

```cpp
// remote video
IZoomVideoSDKRawDataPipe* pipe = user->GetVideoPipe();
pipe->subscribe(ZoomVideoSDKResolution_720P, videoDelegate);

// remote screen share
IZoomVideoSDKRawDataPipe* sharePipe = user->GetSharePipe();
sharePipe->subscribe(ZoomVideoSDKResolution_720P, shareDelegate);
```